**We're moving overnight jobs to batches and turning on prompt caching across a few Claude models. Do I have to hunt down separate rate sheets for those?**

No separate sheets are needed. The Claude Platform Pricing page, https://platform.claude.com/docs/en/about-claude/pricing, carries the full price list, with batch discounts and prompt caching rates included.

Batch API requests are 50% off. Caching needs a per-model lookup, since the price of a cache read varies. On Claude Fable 5, input is $10 per million tokens (MTok), a cache read is $1 / MTok, a 5-minute cache write is $12.50 / MTok and a 1-hour cache write is $20 / MTok. Reads cost 2.5% of base input on Claude Fable 5.2 and 5% on Claude Opus 5.6, compared with 10% on Claude Fable 5.